**Decision guide: which Zoom Plugin skill to open**

The Zoom Plugin, a partner-built Claude plugin in the `anthropics/knowledge-work-plugins` GitHub repository, has eight primary entry skills. Each one is a `SKILL.md` workflow file under `skills/`. The guide below matches a developer's situation to a skill.

**The next step is unclear.** Open `skills/start/SKILL.md`. It is the default routing entry point.

**The work is still being planned.**
- When the question is which Zoom developer product fits, use `skills/plan-zoom-product/SKILL.md`.
- When an idea needs to become an implementation plan, use `skills/plan-zoom-integration/SKILL.md`.

**Something needs to be set up.**
- Deciding on the auth model and the redirect flow belongs to `skills/setup-zoom-oauth/SKILL.md`.
- Planning a Zoom MCP workflow for Claude belongs to `skills/setup-zoom-mcp/SKILL.md`.

**It is time to implement.**
- A meeting app, whether embedded or managed, goes to `skills/build-zoom-meeting-app/SKILL.md`.
- A meeting bot or a recorder goes to `skills/build-zoom-bot/SKILL.md`.

**An integration is failing.** Open `skills/debug-zoom/SKILL.md`, whose job is to isolate the integration layer that is failing.

The folder names help with recall, because each prefix signals a stage of work. Two skills begin with `plan-`, two with `setup-` and two with `build-`. The remaining two, `start` and `debug-zoom`, stand alone. The two setup skills are easy to confuse: one concerns authorization for a Zoom app, and the other concerns an MCP workflow that Claude will use.